Professor Lindqvist is known for sharp edits to his students' abstracts. When he tries to list his editing principles for Claude, though, he manages only "be concise" and "be clear," which falls far short of what he actually does on the page.

A better starting point is a finished piece of his own editing. After doing a piece of work well, he can show it to Claude, ask Claude to work out the rules he followed, and have those rules saved as a skill, meaning a set of written instructions that Claude opens when a job matches it. The method is useful because his own work shows Claude things he would not have thought to write down. The Claude Academy course AI Fluency for Scientists (beta) teaches this with a paragraph-rewriting exercise.